Two friends from Noor's research lab saw the tool-call counter in her terminal and asked for a copy. The counter is a Claude Code mod, a plugin whose hooks run when events happen in Claude Code. She put off replying because she thought she first had to set up a marketplace, a place that lists plugins for people to install.

For a few people, no marketplace is needed. Noor can send them the plugin's directory as it is, or make a `.zip` of that directory and send the archive.

One check comes first. She runs validation on the directory, which fails if the manifest's `name` is reserved for Anthropic's own plugins, such as one starting with `claude-`:

```bash
claude plugin validate ./first-mod
```

Mods need Claude Code v2.1.287 or later, so her friends check theirs with `claude --version`.